**Q: If I supply SSH connections through `sshConfigs` in Claude Desktop on 3P, will users connect with zero prompts the first time? And which one do new sessions pick?**

Not always zero. For a connection from the `sshConfigs` list, the app doesn't first ask the user to confirm the host. SSH's own host-key checks still apply, though. If the host is missing from the user's `known_hosts`, the first connection may ask the user or fail.

On the default: while `disableDesktopLocalSessions` is on (the key that turns off Code sessions running on the device), new sessions default to the first SSH connection in the user's list. That first connection can be one you delivered through `sshConfigs`.